Cached tokens get no exemption from the surcharge for US-only inference on the Claude API. With Claude 4.6 and later models, cache writes and cache reads are each priced at 1.1 times their standard rate, and so are input and output tokens. The setting that triggers this is `inference_geo: "us"`, which confines model inference to US-based infrastructure. A request that uses `inference_geo: "global"` instead may run in any available geography and pays the standard price in all four token categories.